**I manage senior planners who lose half their week to building reports. Did JAKALA's Claude setup actually free up that kind of time, and where did it go?**

By JAKALA's account it did. In Anthropic's case study, roughly 70 percent of the senior time that had gone to data assembly, reporting and status documentation shifted to strategic and advisory work. That result is for client accounts on JAKALA's hybrid agent model, where Claude-based agents work through the account data and people review, approve and execute. The starting point at the Milan data and AI company resembled yours: senior planners on multi-market accounts were spending 40 to 60 percent of the week assembling data, building reports and stress-testing hypotheses rather than making decisions.